The lead engineer at a tutoring marketplace has four payment jobs ahead on Stripe: a page where students pay, monthly plans, code that reacts to payment events, and a platform setup for the tutors. He worries that old tutorials will lead his team to outdated interfaces.

The Stripe plugin for Claude, listed in the plugin marketplace on claude.com, addresses both the jobs and the worry. Its listing says it provides best practices guidance for implementing checkout flows, subscriptions, webhooks and Connect platforms, which line up with his four jobs in that order. The listing adds that the plugin helps developers avoid deprecated APIs and follow Stripe's recommended patterns.

To get this guidance, the team installs the plugin, which connects Claude to Stripe's MCP server, and asks Claude about Stripe best practices while implementing each payment flow.